An unrecognized certificate authority (CA) on a Claude Enterprise MCP tunnel's page may be an older CA that one install continues to serve. That possibility gets ruled out first, working with an Owner (Owner or Primary Owner) through the "Revoke an unused certificate" procedure. A CA that remains unexplained afterward calls for more than revocation: whether or not the Owner already revoked it, the organization should also carry out the response for a compromised MCP tunnel.